A reporter covering enterprise technology has an hour to summarize how Anthropic is widening access to its strongest model for security work, and she needs the list of changes along with which ones had actually shipped.

Anthropic's announcement of August 21, 2026 set out four steps to bring the cybersecurity capabilities of Claude Mythos 5 to more defenders. Two were launched that day. Claude Security, Anthropic's product for scanning codebases for vulnerabilities, began running its scans on Claude Mythos 5, and Anthropic launched the Defender Advantage Fund (0xDAF), with $35 million in credits for open-source security. The other two were still ahead. Integration of Claude Mythos 5 into partners' cyber defense tools was described as coming soon, and Anthropic shared plans to expand its Cyber Verification Program, which already gave vetted defenders reduced safeguards on Opus and Sonnet models.